**Sample notice to members of a Slack channel that is leaving Claude Tag**

Team,

On Friday we will remove `#launch-planning` from Claude Tag using the Claude Tag API, a beta offered to Claude Enterprise organizations. The launch is over and the channel is being retired. The removal cannot be reversed, so please read this before Thursday.

**Finish your sessions.** Sessions with Claude that are still running get deleted like all the others, transcripts included. Claude's memory of the channel, the routines (scheduled tasks) and the artifacts published from here are deleted as well.

**Ask for exports now.** Any transcript you want to keep has to be exported first. The exports identify this channel by its agent ID.

**Speak up if you still need the history.** A channel reset is the alternative: it clears the channel's settings but keeps sessions and memory. We chose removal because we believe nobody needs them.

**Not everything is certain to disappear.** Workspace notes Claude saved from this channel, files on our self-hosted runners, and some restarted or expired sessions with their transcripts can remain. So can artifacts that one of you now owns, or that were published before the channel got its current ID.

**Mentioning Claude afterward.** The channel will inherit whether Claude is on, and removal does not change that inherited value. Where it is off, Claude stays off. Ours is on, so a mention would get an answer and would set the channel up again under a new ID, with no settings of its own and without the memory we deleted.